An audiobook studio's casting tool keeps a hard-coded list of Claude models that may return character sheets as schema-shaped data. Every other model falls back to prose and a hand-written parser. The list has no Fable or Mythos entries, and a developer wants to know which to add.

The schema path is structured outputs, where Claude's response follows a JSON schema sent with the Claude API request. Fable and Mythos each support it in versions 5, 5-1 and 5-2:

| Version | Fable | Mythos |
|---|---|---|
| 5 | `claude-fable-5` | `claude-mythos-5` |
| 5-1 | `claude-fable-5-1` | `claude-mythos-5-1` |
| 5-2 | `claude-fable-5-2` | `claude-mythos-5-2` |

`claude-mythos-preview` supports structured outputs too, which brings the additions to seven IDs: three Fable and four Mythos. Requests to any of them can skip the fallback parser.